Two services power a car-sharing company's roadside helper, one in Java and one in Go, and neither ever constructs a message object by hand. The lead wants to know whether the Claude API SDK upgrade for API version `2026-10-21`, which splits `MessageParam` into one type per role, requires changes where messages are built.

Calls to the following SDK helpers need no edit for that split. In Java SDK v3, `addUserMessage`, `addAssistantMessage`, and `addSystemMessage` are unchanged when given a `String`. So are `addMessage` with a `Message` or a `MessageParam`, and `Message.toParam()`. In Go SDK v2, `NewUserMessage`, `NewAssistantMessage`, `NewBetaUserMessage`, and the `ToParam` methods of `Message` and `BetaMessage` work as before.

The list has limits. Java's builder methods that take a list of content blocks were renamed, and Go's `NewBetaSystemMessage` now takes blocks of type `BetaSystemMessageParamContentUnion`.